**What does the Anthropic Java SDK give me for JSON in both directions of a tool call?**

*Trying to work out how much serialization glue I have to budget for.*

The beta types offer one helper for each direction. Inbound, `BetaToolUseBlock.input(Class<T>)` parses the JSON parameters of Claude's tool call into an instance of your tool class. Outbound, `BetaToolResultBlockParam.Builder.contentAsJson(Object)` takes your result object and passes it back to Claude.

```java
static class Weather {
    public String temperature;

    public Weather(String temperature) {
        this.temperature = temperature;
    }
}

GetWeather tool = toolUseBlock.input(GetWeather.class);

BetaToolResultBlockParam result = BetaToolResultBlockParam.builder()
    .toolUseId(toolUseBlock.id())
    .contentAsJson(tool != null ? tool.execute() : new Weather("unknown"))
    .build();
```

`GetWeather` is the class registered with `addTool()`, and its `execute()` method returns a `Weather`. Declare tool classes as top-level or `static` nested classes, since Jackson, which the SDK uses to deserialize tool inputs, cannot instantiate non-static inner classes.